Priya runs the platform team at a logistics company. Each time a product group starts building with Claude, she wants her onboarding script to set up a separate, named area for that group inside the company's Anthropic organization.

The Claude API's Create Workspace endpoint does this. A `POST` to `/v1/organizations/workspaces` creates a Workspace in the organization. The endpoint accepts an optional `anthropic-version` header and takes its settings as a JSON body.

```bash
curl https://api.anthropic.com/v1/organizations/workspaces \
    -H 'Content-Type: application/json' \
    -H 'anthropic-version: 2026-10-21' \
    -H "Authorization: Bearer $ANTHROPIC_API_KEY" \
    -d '{"name": "Route Planning"}'
```

The response is a Workspace object, so Priya's script can read the new `id` from it and store that value in the group's onboarding record.